**Q: I signed in to Google Drive from Claude's connector settings. How do I actually use it in a chat now?**

Connecting the Google Drive connector is a one-time step, and you then turn it on in the conversation where you want it. Select **+** at the lower left of Claude's message box, look for **Google Drive** under **Connectors** or **Plugins**, and switch it on. After that, either ask a question that depends on your files or ask Claude to create a file. A request such as "Read the Q3 budget spreadsheet and tell me which lines are over plan" is a good first test. The connector works on Free, Pro, Max, Ultra, Team, and Enterprise plans. On Team and Enterprise, an Owner has to add it for the organization before it shows up in your connector list.